Swap the model of a Claude Managed Agents agent in Terraform, or turn off one of its tools, and the apply publishes a new version of that agent on the server. This holds for every change made through the beta Anthropic Terraform provider. When something has to stay on one particular version, pin it using the `version` attribute that the `anthropic_beta_agent` resource exports.